**Our whole API team needs Claude Code to reach the shared package, but I alone sometimes poke at the web package. Where should each of those go?**

Split them by who needs the access. The shared package is needed by everyone working in the area, so commit it under `additionalDirectories` in `.claude/settings.json`, here `packages/api/.claude/settings.json`:

```json
{
  "permissions": {
    "additionalDirectories": [
      "../shared"
    ]
  }
}
```

The web package is your personal selection. Put `../web` under the same setting in `.claude/settings.local.json`, or for one-off access pass the flag at launch with `claude --add-dir ../web`. All of these routes let Claude read and edit the files. Relative paths in the setting resolve against the directory you start Claude from, which in this example is `packages/api/`.